**Q: I exported my AWS access keys, yet my SDK client for Claude in Amazon Bedrock seems to be using an old API key. Don't access keys win?**

They don't if `AWS_BEARER_TOKEN_BEDROCK` is set. An SDK client for the `bedrock-mantle` endpoint picks credentials in this order:

1. Whatever credentials you pass when creating the client.
2. The `AWS_BEARER_TOKEN_BEDROCK` environment variable, which holds a bearer token (an Amazon Bedrock API key).
3. The client's AWS credential chain, which includes `AWS_ACCESS_KEY_ID`, `AWS_SECRET_ACCESS_KEY`, and `AWS_SESSION_TOKEN`.

A leftover bearer token in your environment therefore outranks the keys you exported. Unset that variable, or pass the credentials you want directly at client creation.